The rollout sequence for a cheaper Claude API configuration starts locally, where keep-or-revert is decided on eval evidence. The winning configuration is then shadow-run on live traffic before cutover, the move of production onto it. The eval keeps running once cutover is done. Savings are confirmed in the usage and cost reports after cutover, and only where the traffic is attributable; a shared API key can make that confirmation impossible.